On a gym chain's app, members can tap "Talk to us" as often as they like. Aiko, who maintains the app, notices that her button runs the video service's setup call on every tap, and she wants to know whether the reference code does the same.

The Zoom plugin's Contact Center iOS patterns do not. For chat, video and scheduled callback alike, they set the service's delegate first, then check the service's `status`, and call `initialize(with: item)` only when it equals `.initial`. The video version for the Zoom Contact Center iOS SDK reads:

```swift
let item = ZoomCCItem()
item.sdkType = .video
item.entryId = videoEntryId

let video = ZoomCCInterface.sharedInstance().videoService()
video.videoDelegate = self
if video.status == .initial {
    video.initialize(with: item)
}
```

To match the pattern, Aiko wraps her setup call in that `if` and keeps the delegate assignment above it. With any status other than `.initial`, the call is skipped.